**Can I put a short note like "here's what the tool returned" in the same message as my tool results?**

No. In Model Context Protocol (MCP) sampling, the feature that lets a server request an LLM completion through the client, a user message that carries tool results (content blocks with `type: "tool_result"`) MUST hold nothing except tool results. Text, image and audio blocks are all disallowed in that message once a `tool_result` block is present.

Keep in mind that sampling is deprecated as of protocol version `2026-07-28`. New implementations SHOULD NOT adopt it, and existing ones SHOULD migrate to integrating directly with LLM provider APIs. If you maintain a server that still uses sampling, the tool-results-only rule applies to it.